Someone maintaining an all-day workshop platform wants a view of everything captioned so far in a session. His code works in short tests, and he wonders whether it will hold for very long events. In the Zoom Video SDK for Web, `transcriptionClient.getFullTranscriptionHistory()` returns the full transcription history, but the Zoom plugin for Claude warns that it may return a Promise for large histories of 100,000+ records. Code that assumes the records come back directly would then receive a Promise instead.

The fix is to test the return value and await it when needed:

```javascript
const history = transcriptionClient.getFullTranscriptionHistory();

if (history instanceof Promise) {
  const records = await history;
  displayHistory(records);
} else {
  displayHistory(history);
}
```

Both branches hand the records to his own `displayHistory` function.